Claude Platform on AWS covers every Fable, Opus and Sonnet model that supports progress updates, and no Mythos model. Progress updates are the short notes that Claude writes between tool calls, available in beta through the Messages API. The seven supported models there are Claude Fable 5.2, Fable 5.1, Fable 5, Opus 5.6, Opus 5.5, Sonnet 5.6 and Sonnet 5.5. Claude Mythos 5.2 and Mythos 5.1 are left off.